To start and stop the flow of raw shared-screen frames from a given participant, an app built on the Zoom Meeting SDK for Windows uses a pair of methods. One takes the user's ID and the share data type; the other takes nothing and ends the subscription:

```cpp
subscribe(userId, RAW_DATA_TYPE_SHARE)
unSubscribe()
```

Note the capital S in `unSubscribe()`. Both methods belong to `IZoomSDKRenderer`, and, as the Zoom plugin's screen share capture example lays out, the app gets that renderer by calling `createRenderer()`.